`anthropic-beta` is the request header that beta-gated fields in a Claude API body depend on, and a prompt cache keep-alive request needs it just as the original call did. A keep-alive replays the previous request with `max_tokens: 0` to refresh the 5-minute cache. If the first call carried `anthropic-beta` and the replay leaves it off, the beta-gated fields in the replayed body are rejected. The rule is to re-send the original request's headers along with its body.